On Windows, a Claude Desktop SSH connection that gets its host by running a command has four prerequisites: Desktop v4.16336.0 or later, a Claude account sign-in, a connection made through the OpenSSH client, and a command that starts with the full path to the program. Machines running macOS or Linux need Desktop v3.6556.0 or later and the same Claude account sign-in. These conditions belong to the settings key that defines such connections, `sshHostCommands`.